# Persisting a setting from the TypeScript Agent SDK: `updateSettings()`

An application built on the TypeScript Agent SDK (`@anthropic-ai/claude-agent-sdk`) controls a session through the `Query` object that `query()` returns. One of its methods, `updateSettings()`, writes to a settings file on disk. The value outlives the current session and reaches later sessions that load the same settings source, meaning the same named settings file.

The method is narrow. It writes a single allowlisted key, the value is a string, and each source has exactly one key that it accepts:

| Source | Key | Where the value goes |
| :- | :- | :- |
| `"localSettings"` | `outputStyle` | Merged into the project's local settings file, `.claude/settings.local.json` |
| `"userSettings"` | `effortLevel` | Saved under `modelSettings` in the user settings file |

An output style written through `"localSettings"` takes effect on the session's next request.

An effort level written through `"userSettings"` becomes the default for the model that the session is currently using, and the running session stays at the level it already has. The `max` level is an exception: it is session-only, so passing it writes nothing. The `"userSettings"` source needs TypeScript SDK v0.3.277 or later, the release that bundles Claude Code v2.1.277.

Three situations make the call reject:

1. The request carries a key other than the one the source allows, such as `effortLevel` sent to `"localSettings"`.
2. The session runs over a remote transport.
3. The session's `settingSources` option excludes the source that the call names.

The method also has no delete operation, so it cannot remove a key from either file.